Workload Identity Federation and App Attest are authentication methods on Claude Platform. They sit beside API keys and CLI sign-in, which is done by running `ant auth login` with the `ant` command-line tool. Workload Identity Federation is the method to set up when code calling the Claude API runs in CI or on a server that has an identity provider. App Attest is a separate option, and the Claude Platform Authentication guide compares it with Workload Identity Federation, API keys and CLI sign-in.